**I run an MCP server that Claude connects to, and I'd like to line up my server's traces with what the Claude API did. Is there anything to correlate on?**

Use the `traceparent` that your server receives. As of December 15, 2026, Claude API tracing (OpenTelemetry span export) covers the requests and notifications that the API sends to your MCP servers, such as `initialize`, `tools/list`, and `tools/call`. Each one has an MCP client span, both on the Messages API and in Claude Managed Agents sessions. The `traceparent` arriving at your MCP server references that client span, so you can match an incoming `tools/call` on your side to the span the API exported for it.